An owner who says "sales has gone quiet, get something moving" is asking for new business in general, not for one prospect list or one email. Meeting that request takes several jobs in sequence: reading the market and competitors, ranking named prospects with a reason for each, drafting outreach that sounds like the owner, and recording each touch in the customer relationship management (CRM) system. Anthropic's Small Business plugin, found in the anthropics/knowledge-work-plugins repository on GitHub, bundles those jobs into one end-to-end skill called grow-pipeline.